**Q: Cell shows #REF!. Whatever it pointed to is gone. Can Claude work out what belonged there?**

Claude for Excel, the spreadsheet sidebar available on all paid plans, did exactly that in Claude Academy's HR headcount planning tutorial. A #REF! error, which signals a broken cell reference, was cascading through the model, and the user asked:

```
There's a #REF! error in cell E15 on the Headcount tab. What's causing it and can you fix it?
```

Claude traced the error to a deleted cell reference. It then analyzed the pattern in nearby cells to figure out what the value should be. To try the same prompt in your own workbook, swap in your cell address and tab name.